**Late results cost more input tokens than their content**

A late result is a `tool_result` sent for an async tool call after its first result, which had `status: "running"`. The Claude API adds short text of its own to both late results and running results, and that text counts toward input tokens. For a late result, the API adds one or two tokens for each line of the application's output, so the overhead grows with the number of lines.